21 CFR 812.150(b)(1), as cited in the device-protocol example text of the NIH/FDA template in Anthropic's clinical-trial-protocol skill, concerns a sponsor who conducts an evaluation of an unanticipated adverse device effect under 812.46(b). That sponsor shall report the results to the Food and Drug Administration (FDA), all reviewing Institutional Review Boards (IRBs) and participating investigators within 10 working days after first receiving notice of the effect. Thereafter the sponsor shall submit such additional reports concerning the effect as FDA requests.